The board meeting preparation Skill is an automated workflow that the venture firm Airtree created for Claude Cowork. It reads all board materials in a portfolio company's Google Drive folder and searches Slack for references to the company and updates. It also browses the web for recent competitor news and market developments and looks at public market comparables in the company's competitor set. Finally, it cross-references this information against the previous board preparation to track what has changed, what commitments were made and what is outstanding.